**Which Google Cloud service account did a Claude Code exchange use?**

When the Claude Code agent proxy obtains credentials for a "gcp" target, the federated token is either used directly or exchanged into a Google Cloud service account. Anthropic's Compliance API (`GET /v1/compliance/activities`) shows which happened on the `ccr_agent_proxy_anthropic_oidc_token_exchanged` event. If the token was exchanged into an account, that account's address appears in `service_account`. An empty value on a "gcp" event means direct use of the federated token, and events for other targets, such as "aws", never fill the field.